**Can I change model, thinking, or effort in Claude Code without leaving the prompt I'm writing?**

Each has its own shortcut, using Option on macOS and Alt on Windows and Linux:

- `Option+P` or `Alt+P` switches models and leaves your prompt intact. On macOS it requires Option configured as Meta in your terminal.
- `Option+O` or `Alt+O` turns fast mode on or off.
- `Option+T` or `Alt+T` enables or disables extended thinking. Thinking stays on for models such as Opus 5.5.

For effort, `Shift+Up` and `Shift+Down` move to the next higher or lower level. You can also press `Ctrl+X` followed by `=` or `-`. The effort change applies to the current session.